**Agent Sandbox add-on on GKE: enabling it**

The Agent Sandbox add-on is GKE's form of the Agent Sandbox controller that self-hosted Claude Managed Agents requires. Its minimum GKE version is 1.35.2-gke.1269000. For a new install of the latest release, upgrade to 1.36.3-gke.1767000 or later if possible, then enable it:

```bash
gcloud beta container clusters update <cluster> --enable-agent-sandbox
```

A cluster where the add-on was on already needs a check on whether migration is required, and having zero sandboxes doesn't exempt it.